**`text` blocks ahead of `wait` aren't guaranteed**

A `text` block is not a dependable carrier for what Claude writes before calling `wait`, the tool it uses to wait for async tool results on the Claude API. That text doesn't always reach your application in that form. Code that handles responses from a model supporting async tools should therefore not assume that such a block will be present before a wait call.